A board-game designer's playtesting tool starts an agent run for every rules revision. The developer wants to tidy up hundreds of old runs and is unsure whether the conversations live in the container or somewhere else.

They live somewhere else. Claude Managed Agents (beta) sessions are stateful resources. Session history and transcripts are kept on Anthropic's servers, outside the sandbox, and persist until you delete the session.

Three things limit session history:

- the API keys for the workspace
- the Developer and Admin roles in the Claude Console
- session deletion

Removing files inside the sandbox does not clear a transcript. The developer deletes the sessions for abandoned revisions, then reviews who holds the workspace's API keys and who has the Developer or Admin role.